The Datadog connector for Claude, an integration for debugging and resolving issues using Datadog telemetry, has two log tools and two event tools among the 24 it lists. The log tools are `search_datadog_logs` and `analyze_datadog_logs`. The event tools are `search_datadog_events` and `aggregate_events`. Each pair includes one search tool.